Actual Count Verification is the last step of the initiating-coverage skill's quality checklist in Anthropic's anthropics/financial-services repository. Before delivery, real counts are filled in. For the DOCX report, pages must be 30-50, charts 25-35, tables 12-20 and words 10,000-15,000. For the XLS model, the tab count should be 15+, and the numbers of historical and projected model years are recorded. If any count is below its minimum, the checklist says to stop and add content before delivering.